A prompt audit has two scheduled moments on Claude Platform. The first is right away, measured against whichever Claude model the application currently calls. The second is each time the model changes. The audit looks for text that was written for a model no longer in use, which piles up because every model generation responds to prompts differently. It counts as a free win: spend falls and quality is not traded away.